**Reading a `cli_api_auto_mode_server_check` line**

Hannah, a network engineer at a hospital supplier, fixed a gateway rule, repeated her request in the same conversation, and exported the logs again. No fresh result showed up, and she suspects the export is broken.

The export is fine. In the Claude Desktop diagnostic report, a session writes each kind of `cli_api_auto_mode_server_check` line only once, so Hannah needs a new session for every test of the provider's Auto mode review. Each line's `data` contains a `state` and a `switch`, and sometimes a `reason`. A `requested` line shows that the session asked the provider behind the gateway to review actions, and the lines that follow it carry the result. She also keeps in mind that the report covers streamed responses only.